# Side by Side: Trace Headers With and Without the Anthropic TypeScript SDK

TypeScript code can reach the Claude API through `@anthropic-ai/sdk`, through raw HTTP or through another client. The choice determines who writes OpenTelemetry trace context, the information that ties a request to a trace, into the request headers.

| | Anthropic SDK | Raw HTTP or another client |
|---|---|---|
| Who fills the headers | The SDK | Your code |
| Your task | Register a global propagator | Call `inject` on the request headers |
| Propagator | `CompositePropagator` with trace context and baggage | `W3CTraceContextPropagator` |

## With the SDK

The SDK sends `traceparent` and `baggage` using the globally registered propagator. Constructing a `TracerProvider` does not supply one, so add it explicitly:

```typescript
propagation.setGlobalPropagator(
  new CompositePropagator({
    propagators: [new W3CTraceContextPropagator(), new W3CBaggagePropagator()],
  }),
);
```

The three propagator classes are exports of `@opentelemetry/core`, and `propagation` belongs to `@opentelemetry/api`. The rest of a console-printing SDK setup uses `@opentelemetry/sdk-trace` for `TracerProvider`, `SimpleSpanProcessor` and `ConsoleSpanExporter`, plus `@opentelemetry/context-async-hooks` for `AsyncLocalStorageContextManager`.

When the SDK runs inside one of your active spans, the trace has three tiers. The Claude API span is the child of the SDK span, which is in turn the child of your span.

## Without the SDK

Your code copies the active span's trace context into the headers that it is about to send, using `@opentelemetry/core` and `@opentelemetry/api`:

```typescript
new W3CTraceContextPropagator().inject(context.active(), headers, defaultTextMapSetter);
```

The arguments, in order, are the active context, the headers object of your request and the setter.